A solo in-house lawyer at a museum has just read a report showing that the AI policy doesn't mention the new visitor chatbot. She could draft a fix, raise it with the director, or gather more detail first, and she wants the options laid out.

The policy-monitor skill in the AI Governance plugin (`ai-governance-legal`, in the anthropics/claude-for-legal repository) ends with a next-steps decision tree, as set out in `## Outputs` of the plugin's CLAUDE.md file. The tree has five default branches: draft the X, escalate, get more facts, watch and wait, and something else. The skill calls these "a starting point, not a lock-in" and tells Claude to customize the options to what it just produced, here a finding about the AI policy. The choice stays with her, in the skill's words: "The tree is the output; the lawyer picks."